Working in the web front end of Square, Block's tool for sellers, is possible for someone who is not a front-end developer by trade, as one Block leader described from his own experience. What enables it is "a bunch of local skills" stored on his laptop. The account comes from Bradley Axen, Head of AI Capabilities at Block, in an October 2026 interview with Anthropic about using frontier models.